# Decision Guide: Does This Step Need an Approval Gate?

An approval gate is a point where a skill stops and asks the business owner before acting. For skills built inside Anthropic's Small Business plugin, the build-agent skill's `skill_authoring.md` reference says where gates go.

| The step | Covers | Gate? |
|---|---|---|
| Sends | email, message, invoice, anything a third party sees | Yes |
| Spends | orders, payments, ad budget | Yes |
| Publishes | posts, listings, public content | Yes |
| Deletes or overwrites | anything not recoverable | Yes |
| Commits | dates, prices, scope | Yes |
| Works internally | reading, computing, drafting, internal file creation | No |

**If the step drafts in the owner's name,** it needs no gate but has a different duty. Before writing an email, post, reply or letter, it reads the plugin's shared voice profile, which a `SKILL.md` reaches by the two-levels-up path to `shared/voice-profile.md`. The skill is also added to that file's reader table, so one correction from the owner holds everywhere. The gate comes afterward, at sending.

**If the step is gated,** the prompt describes the action before asking, such as the number of emails, the total amount and the sending address. "Ready to proceed?" asks the owner to approve something unseen. The reference calls that a rubber stamp rather than consent and warns that after the first failure the owner stops trusting every gate in the plugin.

**If the gates pile up,** count them. Three to five is considered healthy, and nine makes the skill worse than manual work.

**Tool pre-approval is a separate setting.** The `allowed-tools` frontmatter field pre-approves tools without granting new ones, and it lists only what the steps use. `Read, WebFetch` covers reading files and fetching pages. `Bash` is never added unless the skill runs a shell command.